Buying API access from a Claude Platform vendor rules a company out of one route to zero data retention (ZDR): applying to Anthropic from the vendor's enrollment link in the Verification Portal. A vendor deciding whom to refer should therefore leave these buyers off the list. Among user profiles, the type that corresponds to a company purchasing API access is `passthrough`.